**Q: How does tres-rollup-review work out how many transactions a rule matches? Does it rebuild the filters itself?**

It asks the TRES Finance engine directly. In the tres-rollup-review skill of the TRES Finance plugin for Claude Code, Check 1, called exact impact, is the core check and is always run. It calls the GraphQL query `subTransactionRollupRulePreview`, which runs the engine's real `query_sub_transactions` with every one of the rule's filters applied server-side. The skill treats the result as the ground-truth match count, so Claude does not need to reconstruct filters by hand. A manually filtered count is used only as a fallback, when the preview query is missing from the org's MCP schema.